`"model_context_window_exceeded"` as the `stop_reason` of a Claude API on-demand compaction request (beta `compact-2026-09-04`) means the summarization prompt had no room; resend with fewer messages or shorter `instructions`. When no summary comes back, `stop_reason` reports how the summarization call ended, and two other values have their own resend fixes. `"tool_use"` says the model called a tool in place of writing the summary, so resend with `instructions` that forbid tool calls. `"max_tokens"` says the summary was cut off, so resend with a larger `max_tokens`.